HTTP status 403 is shared by all four error codes listed for the Claude API's beta Get Bundle Domain endpoint, which fetches one Claude Tag Bundle Domain (a Bundle's network rule). The status alone therefore does not tell those cases apart. The value of `error.details.error_code` does, and the listed values are `organization_level_scoped_api_key_required`, `compliance_configuration_restricted`, `claude_tag_writes_not_enabled` and `api_key_scope_missing`. General HTTP errors can occur in addition to these four.